**Agent Battle: dead server, dead bot, hung bot. Same fix for all three?**

Yes. The decision tree in the `cwc-fix` command of anthropics/cwc-workshops prescribes one command for these cases:

```bash
./setup.sh --restart
```

Each has its own symptom. A missing `java` process means the server died. A missing `node bot.js` process means the bot died, often from a heap out-of-memory error after long runs or because the server kicked it. If the bot's process is alive but its state is unreachable, the bot has hung and needs to be killed and restarted with that same command.